Approve Spend Limit Increase Request and Deny Spend Limit Increase Request are the two endpoints of the Claude platform's organization API that decide a pending spend limit increase request. Both use `POST`, both name the request by its `spend_limit_increase_request_id` in the path, and they differ in the last path segment, `approve` or `deny`.

```
POST /v1/organizations/spend_limit_increase_requests/{spend_limit_increase_request_id}/approve
POST /v1/organizations/spend_limit_increase_requests/{spend_limit_increase_request_id}/deny
```